**Q: Session went idle with an error mid-MCP Task, and the script never got its result. Cause?**

Check reauthentication. In Claude Managed Agents (beta, header `managed-agents-2026-04-01`), that happens when a session requires reauthentication before an MCP Task (a long-running MCP call in a session with async tools) ends. Prevention depends on the platform.

On Claude Platform on AWS, it occurs 6 hours after the last user event, so send a `user.message` before that point. The message doesn't reauthenticate a subagent's thread, which is why long MCP Tasks belong on the primary thread.

On first-party Claude Managed Agents, it can occur once a session is several days old. There, begin long MCP Tasks in a new session.